**The `tools` parameter across a hand-written Claude tool loop**

`tools`, the list of tools sent with a Claude API request, stays the same throughout a manual tool loop. A request that delivers `tool_result` blocks includes the identical `tools` that the first request had. After sending it, check the new response's `stop_reason`: a value of `tool_use` means Claude is calling tools again, so the code runs them and replies once more. The cycle goes on until a response stops for some other reason.